**Q: A latency tweak for my Claude API app is described as one that "adds no cost." So it's safe to ship without testing, right?**

No, that phrase promises less than you're reading into it. In the claude-api skill's `/claude-api latency-optimize` workflow, "adds no cost" refers to dollars alone: the change doesn't raise what you pay. It tells you nothing about whether your application's answers stay the same.

No change counts as free, safe or unable to alter answers until an eval says so. The eval is your project's test of answer quality, and it has to be run against the change on your workload. A tweak with no effect on your bill goes through the same quality check as one that costs more.